**Q: We work at the line level a lot. What does stub's Claude plugin list for adding lines, and is there anything for attachments or tag cleanup?**

For lines, the stub accounting plugin's Claude marketplace listing names two tools: `add_document_line` and `add_journal_line`. The first name refers to a line on a document and the second to a journal line. Attachments are represented by `attach_file`, and the tool whose name refers to clearing tags is `clear_entity_tags`. Some related names appear in the same tool list: `delete_document_line` is listed alongside `add_document_line`, and `create_tag` is another tool with "tag" in its name.